**An inventory with surprises and gaps**

A developer at a fitness app company generates an inventory of hosts that Claude can contact. It contains rules her scripts never created, her cleanup script can't remove some of them, and a service Claude calls daily is missing.

All three fit how the Claude Tag API (beta, Claude Enterprise organizations only) lists a Claude Tag Bundle's domain entries, its allow and block rules for hosts. In Python the call is `client.beta.organization.claude_tag.bundles.domains.list("capp_011CZkZjLP1cWxj5EtMmdgbq")`.

The list includes entries added in claude.ai, which accounts for unfamiliar rules. Some entries can be read-only, and the API can't update or delete those. Each entry carries a `read_only` field.

The list also leaves out hosts that credentials allow. A service that needs a key or password is set up with a credential and needs no domain entry, so her audit must also read the Bundle's credentials.